**An experienced engineer, in a hurry**

*Sign-in button is done. Give me the diff that turns it into the Linked billing one.*

Two lines change, because both Claude Platform OAuth (beta) buttons have the same design:

```diff
-<a class="claude-button" href="/auth/claude">
+<a class="claude-button" href="/claude/billing/link">
   <!-- same Claude logo SVG -->
-  Sign in with Claude
+  Link your Claude organization
 </a>
```

The `href` moves from `/auth/claude` to `/claude/billing/link`, and the words become "Link your Claude organization". Both paths are sample values for routes on your own back end: the first starts the sign-in, and the second starts the Linked billing approval. The `claude-button` class and the logo SVG stay exactly as they were.